During code review on a warehouse inventory dashboard, a reviewer spots the comment "TODO: find out how to reach Claude on Bedrock from PHP." The feature explains stock discrepancies in plain language, and the infrastructure team has said that it must go through Amazon Bedrock's `bedrock-mantle` offering.

The Anthropic PHP SDK covers `bedrock-mantle` with a dedicated class, `Anthropic\Bedrock\MantleClient`. It is created with `new`, passing the AWS region as the named argument `awsRegion`:

```php
use Anthropic\Bedrock\MantleClient;

$client = new MantleClient(awsRegion: $region);
```

Here `$region` holds the AWS region that the team uses. The same namespace has a second class, `Anthropic\Bedrock\Client`, which is meant for `bedrock-runtime` and its `InvokeModel` API. Since the dashboard targets `bedrock-mantle`, the reviewer replaces the TODO with `MantleClient`.